**Q: I'm embedding an agent with the Claude Agent SDK. Is there a way to run my own code at certain moments, like right before it calls a tool?**

Yes, that is what hooks are for. In the Claude Agent SDK (Python and TypeScript), a hook is a callback that fires at a specific point in the agent loop. The agent loop is the cycle in which Claude evaluates your prompt, requests tool calls, receives the results, and repeats until it responds without calling a tool.

Each hook is tied to a named event. `PreToolUse` fires before a tool runs, `PostToolUse` fires after a tool returns, and `Stop` fires when the agent finishes. Other events cover prompt submission (`UserPromptSubmit`), subagents spawning or completing (`SubagentStart`, `SubagentStop`), and context compaction (`PreCompact`). For your case, use `PreToolUse`.